Andre often steps away from a sandbox VM and returns to find that a question about a dangerous delete expired. He added a timeout variable to a Claude Code settings file, which is the wrong place for it.

`CLAUDE_CODE_DISABLE_DANGEROUS_RM_TIMEOUT` belongs in the environment that starts Claude Code, such as the shell or the Agent SDK's `env` option:

```bash
export CLAUDE_CODE_DISABLE_DANGEROUS_RM_TIMEOUT=1
claude --permission-mode bypassPermissions
```

It changes how critical-path removals, such as `rm -rf ~`, are handled, and the effect differs by mode. In `bypassPermissions` mode, which is for isolated containers and VMs only, the terminal prompt loses the two-minute limit that applies in v2.1.281 and later, and the VS Code chat panel asks the user. In `auto` mode, the classifier model decides in the terminal, the VS Code chat panel, `-p` runs and Agent SDK sessions.